Every morning, the owner of a small brewery wants a quick look at what the overnight purchasing agent did. Her developer had planned to hold a live connection open all night and copy everything into a log file, which is more machinery than a morning check needs.

Claude Managed Agents lets code ask for a session's events with an ordinary request. In the TypeScript SDK, `client.beta.sessions.events.list` takes the session ID, and the events are found in the `data` array of the result. Each event has a `type`, such as `agent.message`, and an `id`.

```typescript
const events = await client.beta.sessions.events.list(session.id);
for (const event of events.data) {
  console.log(`${event.type}: ${event.id}`);
}
```

This is polling, the counterpart to reading events live through `client.beta.sessions.events.stream`.